**With forty edits to track in a Word document, wouldn't one big script be the approach the docx skill prefers?**

It prefers batches. The redlining workflow of the docx skill, which covers review with tracked changes, tells Claude to group related changes into batches of 3-10. Each batch is implemented together in a single script and tested before Claude moves to the next one. The skill gives three reasons: a smaller batch makes errors easier to isolate when debugging, batching allows incremental progress, and a size of 3-10 changes still maintains efficiency. Forty edits would therefore be spread over at least four scripts. The docx skill is one of the examples in Anthropic's November 2025 article on creating Skills.